Most Claude calls in a community radio station's scheduling tool are casual, but one runs at midnight and writes the next day's on-air rundown. That single call deserves more persistence than the others, and the developer doesn't want to change behavior elsewhere.

The Anthropic Go SDK accepts `option.WithMaxRetries()` on an individual request, placed after the params argument. It overrides the client's setting (2 unless configured otherwise) for that call alone:

```go
message, err := client.Messages.New(
	context.TODO(),
	anthropic.MessageNewParams{
		MaxTokens: 1024,
		Messages: []anthropic.MessageParam{
			anthropic.NewUserMessage(anthropic.NewTextBlock("Draft tomorrow's rundown.")),
		},
		Model: anthropic.ModelClaudeOpus5_6,
	},
	option.WithMaxRetries(5),
)
```

The midnight request to the Claude API can now be retried up to five times on retryable errors. If the context has a timeout, it covers all the retries and doesn't start over.